A regional freight broker runs shipment-tracking agents on its own servers. Every request into the cluster crosses a corporate firewall, and model calls leave through an internal gateway. The platform engineer is planning an upgrade from release 0.16.0 and has budgeted time only for swapping images.

That plan misses a step. Upgrading self-hosted Claude Managed Agents from 0.16.0 or earlier needs extra network work whenever traffic to or from the server passes through a proxy, firewall, or model gateway. The broker has two of these.

The work covers both directions. For traffic to the server, the engineer checks path rules, adding `/cma-server/` alongside `/cma-onprem/`, and checks redirects on a Kubernetes dispatcher's `ANTHROPIC_BASE_URL`. For traffic to the inference provider, the checks are injected `cache_control`, request filtering, streaming, and web tools. Unless a step says otherwise, this work happens while the old release is still running.